An admin who sent a teammate a link for entering a service's secret in Claude Tag may want to withdraw it or get another copy before it is used. Both actions start from the pending link's row, which is on the connector's page under **Access from** or, for a service with no connector yet, on the **Claude's connectors** tab. Open the row's **⋮** menu and choose **Revoke link** to withdraw the setup link. To copy it, choose **Copy link for another admin**, an option that is no longer available once the link has expired.